**Troubleshooting: a Claude for Government portal change hasn't shown up in Claude Desktop**

*Symptom.* An administrator saved a configuration change in the Claude for Government portal, for example a new banner message, and a user who has Claude Desktop open does not see it yet.

*What to rule out.* A missing push from the device management system is not the cause. Portal configuration changes are never something that Intune, Configuration Manager, or Jamf has to deliver, since Claude Desktop retrieves them from Claude for Government on its own. Redeploying the configuration profile, which carries the bootstrap address that tells the app where to reach Claude for Government, is unnecessary.

*Steps.*

1. Find out which version of Claude Desktop the user runs. The interval between checks depends on it:

| Claude Desktop version | Periodic re-check |
|---|---|
| 1.46388.1 and later | About every 10 minutes |
| Earlier than 1.46388.1 | About every 30 minutes |

2. Compare that interval with the time since the change was saved. If less time has passed, the app may simply not have checked yet. Both figures are approximate.
3. To get a check without waiting for the next interval, have the user quit Claude Desktop and start it again. The app looks for configuration changes each time it launches, in addition to its periodic check.
4. If the device is on a version earlier than 1.46388.1, update it. Deployments for Claude for Government should use Claude Desktop 3.1623.4 or later.